Told simply to "be brief", a freight-claims agent began sending adjusters shorthand full of arrows and abbreviations, with the verdict still at the bottom. The developer wants short summaries that a busy person can read.

For Claude Fable 5, a brevity prompt that ranks readability above conciseness fits:

```text
Lead with the outcome. Your first sentence after finishing should answer "what happened" or "what did you find": the thing the user would ask for if they said "just give me the TLDR." Supporting detail and reasoning come after. Being readable and being concise are different things, and readability matters more.

The way to keep output short is to be selective about what you include (drop details that don't change what the reader would do next), not to compress the writing into fragments, abbreviations, arrow chains like A → B → fails, or jargon.
```

The adjuster gets the finding first, and length falls through omission of details.